**Where should a new Claude API key be saved?**

A key that you have just generated in the Claude Console, for instance to replace one that you revoked after a suspected compromise, has to be stored before you move on. Anthropic's instruction is to make sure it goes somewhere secure, and to avoid version control as a home for it. The kind of secure location that Anthropic names for this purpose is a secrets management system.